A person who wants a small custom tool, such as a menu bar timer or a photo renamer, begins by telling Claude about it in a chat. Typing "Make a Windows app that renames the photos in a folder by date" or "Make a Pomodoro timer that lives in my menu bar" is the building step. What Claude produces is an artifact, which can then be put on the computer as an app through Claude Desktop's beta Install as app feature.